# Design Note: Worker and Cleanup for a Self-Hosted Managed Agents Environment

**Context.** The team is building on Claude Managed Agents (beta) with a self-hosted environment, and needs to settle how the worker is obtained and which methods the teardown code may call.

**Worker class.** The SDKs supply a self-hosted worker class named `EnvironmentWorker`. Its location depends on the language.

| Language | Import from |
| --- | --- |
| Python | `anthropic.lib.environments` |
| TypeScript | `@anthropic-ai/sdk/helpers/beta/environments` |
| Go | `anthropic-sdk-go/v2/lib/environments` |

**Two routes to one class.** Besides the import, the client offers `client.beta.environments.work.worker(...)`, a factory that returns the same `EnvironmentWorker` class. Choosing between them does not mean choosing between two worker types. The Python service will use the factory, because it lives in the `environments.work` namespace next to the client methods `poller`, `stats` and `stop`. Modules that need the class name can still import it:

```python
from anthropic.lib.environments import EnvironmentWorker
```

**Teardown.** Removal methods vary by resource, so cleanup code is written per resource. Environments accept both `client.beta.environments.delete` and `client.beta.environments.archive`, and Sessions, Vaults, Credentials and Memory Stores offer the same pair. Session Resources, Files, Skills and Memories have `delete` and no `archive`, which rules out a generic step that archives everything. Agents are the reverse case, with `archive` and no `delete`.

**Headers.** The SDK attaches `anthropic-beta: managed-agents-2026-04-01` to `client.beta.environments.*` calls automatically, so the service sets no beta header for them by hand.